**Q: I assumed `agent.updated` fires on any edit to a Managed Agents agent. I ran an update and heard nothing. Is my endpoint broken?**

Possibly not. In Claude Managed Agents, the `agent.updated` webhook means that a new agent version was published. An update that does not create a new version does not fire it, so silence is the expected result in that case. Read the event as "new version available," and fetch the agent for its current state.

Agents have four webhook types in total: `agent.created`, `agent.updated`, `agent.archived` and `agent.deleted`. The last one marks permanent deletion and leaves no object to fetch. If your update did publish a new version and nothing arrived, confirm that the endpoint was subscribed to `agent.updated` at the moment the event was emitted.